Webhooks in Claude Managed Agents (beta) tell you when a session needs attention. Subscribe to the relevant ones, such as `session.status_idled` for sessions that go idle, and verify the signature on each delivery. Webhooks should not be the only monitoring channel, because you can miss a delivery. Pair the subscription with a scheduled task that lists your sessions and checks the idle ones.